Pet sitters on a marketplace receive AI-written care summaries for each booking. The engineer told to lower the Claude API spend finds no eval, test suite or outcome check for those calls, and wonders whether to shelve the project until one exists.

A cost-optimization pass continues without one, but the report states the gap prominently: with no quality check, savings cannot be told apart from regressions. The levers are then treated by kind.

Free wins lower cost without lowering output quality: prompt caching, input-token hygiene, loop hygiene, output-token hygiene and batch processing. These are safe to propose regardless.

Tradeoffs exchange cost for intelligence: budgets, effort, model choice and multi-model architectures. Every one is marked "needs an eval before applying". The `/claude-api cost-optimize` workflow also asks the developer what outcome check they are able to provide.